`file_sha256` on the Compliance API's `claude_file_exported` activity is the SHA-256 digest of the exported file's bytes, written in lowercase hex. Its purpose is to let an auditor match the event to a copy of the file, since the file itself is never recorded. The field is set when `export_destination` is "connector" (an MCP server), unless the organization has a customer-managed key.